`tres-asset-balance-validation`, a skill in the TRES Finance plugin for Claude Code, is meant to trigger when a user asks to validate, verify, cross-check or audit TRES balances against on-chain data or DeBank. It also applies when the user asks whether their balances are correct or wants to see discrepancies. Its example phrases include "Validate my balances" and "Check my wallets against DeBank".